**Q: I need connector usage for all of April as one total per connector. Do I have to call the API thirty times, once per day?**

One date-range query covers it. On the Claude API's Get Connector Usage endpoint, `GET /v1/organizations/analytics/connectors`, the optional `starting_date` parameter enables rollup mode, which returns one row per entity aggregated over the whole range instead of a single day.

`starting_date` is a UTC date in YYYY-MM-DD format, it is inclusive, and it can be no earlier than 2026-01-01. It cannot be combined with `date`, the single-day parameter.

```
GET /v1/organizations/analytics/connectors?starting_date=2026-04-01&ending_date=2026-05-01
```

`ending_date` is exclusive, so this range stops after April 30. You need a Claude Enterprise plan and an API key with the `read:analytics` scope.